grow-pipeline is a skill in Anthropic's Small Business plugin, published in the GitHub repository anthropics/knowledge-work-plugins. It fills a business owner's sales funnel end to end. The skill reads the market and the competition, builds a ranked list of named prospects with a reason attached to each, writes personalized outreach in the owner's own voice, and logs every touch to the CRM (the customer relationship management system). It is intended for an owner who wants new business generally, with requests such as "I need more leads" or "fill my funnel," rather than one who asks only for a list or a single email.